A knitting-pattern marketplace wrote a small loader that opens `~/.aws/credentials`, parses out the keys, and hands them to its Claude client. The loader exists twice, once in Python and once in TypeScript.

Both copies can go. The `AnthropicBedrock` client for Amazon Bedrock treats access keys as optional in either language. Left without them, it authenticates through the default AWS credential providers, which include `~/.aws/credentials` and the `AWS_ACCESS_KEY_ID` and `AWS_SECRET_ACCESS_KEY` environment variables.

```python
from anthropic import AnthropicBedrock

client = AnthropicBedrock(aws_region="us-west-2")
```

```typescript
import AnthropicBedrock from "@anthropic-ai/bedrock-sdk";

const client = new AnthropicBedrock({ awsRegion: "us-west-2" });
```

The region is resolved separately from the credentials. Python can take it from `~/.aws/config`, while TypeScript doesn't read that file for it. To confirm that the AWS CLI's configured credentials work, run `aws sts get-caller-identity`.